A gateway operator at an engineering consultancy keeps a list of permitted request headers. He has heard that Claude Code can send various experimental extras and fears he must allow all of them before staff can use Claude Desktop on 3P (third-party deployments), whose Claude and Code tabs run on Claude Code.

The list is shorter than that. On most LLM gateway deployments, Claude Desktop turns off Claude Code's experimental beta features other than MCP tool search, the feature that loads MCP tool schemas on demand. Two further exceptions remain:

- the provider's Auto mode review
- the per-turn control and thinking values, which sessions on newer models such as Claude Sonnet 5.5 send in `anthropic-beta`: `per-turn-control-2026-07-01` from Claude Desktop 19.28495.1, and `thinking-token-count-2026-05-13` and `thinking-display-updates-2026-08-18`, which can appear from 20.24353.0

He should plan for these together with `tool-search-tool-2025-10-19`.